**Letting Chat install packages while analyzing files**

An admin of a third-party (3P) Claude Desktop deployment who wanted Chat to fetch packages during file analysis could, from v2.42304.0 on 2026-10-15, add the needed hosts to `coworkEgressAllowedHosts`. Those hosts became reachable from a sandbox that earlier had no network by default; an absent or empty list leaves it offline. Note that nothing asks the user for approval before its commands run, matching Cowork. The sandbox in question is Chat's file-analysis sandbox, `chatAdvancedFileAnalysisEnabled`.